**The reach of the Claude API restrictions on limited sandboxes**

Claude Managed Agents is in beta and uses the beta header `managed-agents-2026-04-01`. Its agents can run code in cloud sandboxes, and when a sandbox is configured with `limited` networking, the Claude API rejects some of the calls that originate there.

Two things must both be true before these restrictions concern a project. First, the `allowed_hosts` setting must let code in the sandbox reach `api.anthropic.com`. Second, that code must call the Claude API. The setting's spelling depends on the SDK language:

| SDK language | Spelling |
| --- | --- |
| Java, PHP | `allowedHosts` |
| C#, Go | `AllowedHosts` |

Where both conditions hold, one large family of affected activity is the management of Managed Agents resources from inside the sandbox. Sandbox code that creates or updates an agent, a session, an environment, or a deployment belongs here. So does code that saves vault credentials or changes a memory store with an API call.

Other cases have a different character. The restrictions matter when a self-hosted worker runs within the sandbox, when sandbox code redeems a fallback credit, and when it authenticates with a key or token that another Claude organization owns. These cases are examples and do not form a complete list.

Observed behavior is an incomplete guide to all of this. Some of the errors arrive at sandboxes in stages, so a script that updates an environment without complaint today may still contain a call that has to move out of the sandbox.